**Q: I'm drafting an MCP proposal that needs a "not found" error. The ones in the Events extension are events-only, so I should mint my own?**

You should reuse them. The MCP Events extension proposal (SEP-3415, created 2026-10-05) introduces five codes that are general-purpose, named for reuse across MCP and not scoped to events: `NotFound` (`-32023`), `Forbidden` (`-32024`), `ResourceExhausted` (`-32025`), `Unsupported` (`-32026`) and `CallbackEndpointError` (`-32027`). Future SEPs SHOULD reuse them and not introduce overlapping codes.

Each code conveys specifics through a typed `data` payload, the pattern of `UnsupportedProtocolVersionError.data`, so one code spans a family of conditions.

The numbers assumed that only `-32020` to `-32022` were allocated at acceptance, and were provisional until then. The current MCP specification is authoritative for them.